Two things are wrong with the parameters that Claude sees for a parcel-pricing tool in a courier company's Java app. A `public` counter used only for logging shows up as something to fill in, and the `private` weight field, which the price depends on, needs to be there.

The Anthropic Java SDK generates the JSON schema for a tool's parameters from the class given to `addTool(Class<T>)` on the beta `MessageCreateParams` builder. A pair of annotations adjusts what that schema holds. `@JsonIgnore` takes a `public` field or getter method out of it. `@JsonProperty` does the reverse and brings a non-`public` field or getter method in.

```java
static class QuoteParcel {

    public String destination;

    @JsonIgnore
    public int timesCalled;      // public, left out of the schema

    @JsonProperty
    private double weightKg;     // non-public, included in the schema
}
```

Neither field has to change its visibility for the schema to come out right.